An operations manager at a delivery company wants to plug in an outside mapping service so that customers can track their orders. Her question is what legal will ask about the supplier.

The Eight-Category Launch Review Framework in Anthropic's `product-legal` plugin (anthropics/claude-for-legal) handles this under third-party interactions, whose key question is "New vendor, partner, or integration?" It checks three things: whether there is a contract, whether there is a data processing agreement (DPA) if data flows, and whether the third party's failure in uptime or security becomes the company's own problem.

The common findings it lists are a new vendor without a DPA, an integration partner with different data practices, and an API dependency without a service-level agreement (SLA). The category is auto-skipped when a launch has no new external parties, but the mapping supplier is new, so it applies.